**Q: `Bash(command:rm *)` gives me a startup warning in Claude Code. `command` is a real parameter, so what's wrong?**

`command` is Bash's primary content field, and `Tool(param:value)` rules can't match those. A compound command could bypass a rule like `Bash(command:rm *)`, so Claude Code ignores the rule and emits the warning you saw. The fields that are off limits:

- `command` for Bash and PowerShell
- `file_path` for Read, Edit, and Write
- `path` for Grep and Glob
- `notebook_path` for NotebookEdit
- `url` for WebFetch

Use the tool's own specifier syntax instead: `Bash(rm *)`, `Read(./path)`, or `WebFetch(domain:host)`. Your rule becomes:

```json
{
  "permissions": {
    "deny": ["Bash(rm *)"]
  }
}
```